The on-call runbook at a water utility says only "upload failed, page the developer" for the meter-reading plugin. The developer would like colleagues to know the next move without waking him.

The Claude Platform Plugins API has a next step for each failed Create a plugin or Create a version response:

- **`400`, `401`, `403`, `413`:** Fix the cause.
- **`429`:** Wait for the time in `retry-after`, then send the upload again.
- **`404`:** Check the IDs sent and the other causes of a `404`. If none fits, handle it as a `5xx`.
- **`409 plugin_name_taken`:** First check whether an earlier attempt of your own made the plugin.
- **No response, or a `5xx` other than `registration_pending`:** Find out whether the upload was stored before resending.

These steps assume one request. Default SDK retries can send several in one call.